Two sprints are blocked out at a translation-app startup for writing a program that confirms Anthropic's record of access events has not been edited. Before starting, the lead developer asks whether something already does this.

Anthropic publishes `axt-verify`, its open-source verifier for the Access Transparency transparency log, at https://github.com/anthropics/axt-verify. That log is an append-only, signed record of an organization's Access Transparency events. It is in beta, available to eligible customers, and read through the Compliance API with the same key and scope as the Activity Feed.

The tool takes its key from `ANTHROPIC_COMPLIANCE_ACCESS_KEY`. `--save FILE` writes the checkpoint (the log's signed commitment to its entries) that a run verified, and `--from FILE` later makes the log prove it still extends that checkpoint. `axt-verify events FILE` checks exported events. The log is informational, and is not designed or certified to satisfy any security, privacy or regulatory requirement.